Nothing happens after a museum's audio-guide writer starts a new job: no draft, no error, only a session that stopped moving. The developer wonders whether the agent is waiting for a curator to answer something.

His agent uses Claude Managed Agents (beta) with a `self_hosted` environment and an attached memory store, a set of files that the SDK worker downloads under `/mnt/memory` for the session. The worker mounts each store when it claims a work item, which is a unit of work taken from Anthropic's queue. If a store can't be mounted at that moment, the worker fails the whole work item. The session emits no error event. It sits in the `idle` state with the stop reason `requires_action`. The explanation exists only in the worker's log, so that is where he should look for the mount failure.